**Self-test: pick the Claude Code environment variable**

Read each situation, name the variable, then check the answer. Every variable here is activated with `1`.

**1.** Your company routes Claude Code through an LLM gateway that has no support for interleaved thinking.
*Answer:* `DISABLE_INTERLEAVED_THINKING`. Claude Code then omits the interleaved-thinking beta header. The same fix applies to a provider without that support.

**2.** You want prompt caching off for the default Haiku model and untouched for the others.
*Answer:* `DISABLE_PROMPT_CACHING_HAIKU`, which applies to that model wherever it runs. Its siblings are `DISABLE_PROMPT_CACHING_OPUS` for the default Opus model, `DISABLE_PROMPT_CACHING_SONNET` for the default Sonnet model, and `DISABLE_PROMPT_CACHING_FABLE` for Fable models.

**3.** You set `DISABLE_AUTOUPDATER`, yet a colleague updated by typing `claude update`. Your team distributes Claude Code itself and users should not self-update.
*Answer:* `DISABLE_UPDATES`. It is the stricter option and blocks all updates, manual `claude update` and `claude install` among them.

**4.** You no longer want to see cost warning messages.
*Answer:* `DISABLE_COST_WARNINGS`.

**5.** Installation warnings appear on a machine with a standard installation. Should you set `DISABLE_INSTALLATION_CHECKS`?
*Answer:* No. The variable does disable those warnings, but it is meant only for cases where you manage the installation location manually. On a standard installation it can mask issues.

Any answer can be applied in the shell before launch. For situation 1 in Windows PowerShell:

```powershell
$env:DISABLE_INTERLEAVED_THINKING = "1"
claude
```